The `~/.claude/projects/` directory is where Claude Code saves conversations locally as the user works. Every message, tool use, and result is written to a plaintext JSONL file under that path. These saved records are what enable rewinding, resuming, and forking sessions. In addition to the conversation log, Claude Code also takes snapshots of the files that Claude edits.